**Do not skip an open request because the money ran out**

Picture a Claude Managed Agents (beta) multiagent session in which thread A has paused at `budget_reached` and thread B is waiting for a custom tool's output. The client should still send `user.custom_tool_result`. Events that settle work already in progress are accepted at the cap, so the budget lets the answer through. Because a pending ask takes priority over the cap, the session as a whole reports `requires_action` in this state.